An application can offer the same tools on two Claude API turns and still lose its prompt cache if their order shifts or the `input_schema` JSON is serialized differently each time. Adding or dropping a tool mid-conversation has the same effect. An unchanging list, a fixed order and deterministic serialization such as sorted keys prevent it. When cache diagnostics compares the two requests and finds this difference first, its `cache_miss_reason` has the type `tools_changed`.